After yesterday's board meeting, held through an embedded Zoom Meeting SDK client, finance analyst Leila asks engineering how long it ran and who attended for how long. For meetings that have already ended, the Zoom plugin's minutes-calculation guide turns to the Zoom Reports API.

Its `getMeetingUsage(meetingId)` function needs two reports, the meeting itself and its participant list, and fetches them together with `Promise.all`. Each request carries a Bearer access token, and the participant request sets `page_size: 300`. `encodedId` is the meeting ID, double-encoded if it contains a slash.

```javascript
const [meeting, participants] = await Promise.all([
  axios.get(
    `https://api.zoom.us/v2/report/meetings/${encodedId}`,
    { headers: { 'Authorization': `Bearer ${accessToken}` }}
  ),
  axios.get(
    `https://api.zoom.us/v2/report/meetings/${encodedId}/participants`,
    {
      params: { page_size: 300 },
      headers: { 'Authorization': `Bearer ${accessToken}` }
    }
  )
]);
```